`HUMAN_PROMPT` and `AI_PROMPT` in a Python codebase point to the Text Completions API, and so do `completions.create` and `max_tokens_to_sample`. The `anthropic` Python SDK no longer includes that API as of version 1.x. When upgrading from 0.x, all four strings belong in the project search, and each match that is an SDK call site has to be edited.

```
rg -n -F "completions.create"
rg -n -F "AI_PROMPT"
```